To find out which repository was taken out of an organization's Claude Code Review setup, look in the Compliance API feed served by `GET /v1/compliance/activities`. The relevant record names the repository and its owner as of the moment of deletion, in `repo_name` and `repo_owner`, and identifies the deleted repository configuration through `config_id`. This record has the type `claude_code_review_repository_removed`.